`agent.message`, `agent.tool_use` and `session.error` each keep their displayable data in a different property when a Claude Managed Agents stream is read with the beta PHP SDK. Messages hold blocks in `$event->content`, and `$block->text` is read only for blocks of type `text`. Tool use exposes `$event->name`. Errors expose `$event->error?->message`, backed by a fallback value.

```php
match ($event->type) {
    'agent.message' => array_walk(
        $event->content,
        static fn($block) => $block->type === 'text' ? print($block->text) : null,
    ),
    'agent.tool_use' => print("\n[Using tool: {$event->name}]\n"),
    'session.error' => printf("\n[Error: %s]", $event->error?->message ?? 'unknown'),
    default => null,
};
```